**Everyone on my team wants a multi-agent redesign to bring down our Claude API costs. Am I wrong to push back?**

The measurements are on your side. Across every comparison run on representative benchmark evals, one strong model at the right effort beat every team shape on cost versus score. An eval-driven cost-reduction search puts multi-model topologies in last place (Step 6) for that reason, after caching health, the prompt audit, the model×effort walk, prompt tuning and the final confirm. Even then, a team is tested only after a task-shape preflight, a check that your task matches one of the few documented exceptions, and the usual outcome is to skip it. Those results describe benchmark evals, so re-measure on your app's own eval before treating the question as settled.